**Deciding whom to ask about a Claude for Government reset error**

When switching browsers on the computer does not get past a reset error for Claude for Government, the next contact is either your network team or Anthropic. Your network team handles it if the address shows a web page from off the agency network; they allow that address's host plus the required network-access hosts. Your Anthropic representative is the contact if it fails there as well or no block turns up; send the address, the error's time and time zone, and the network's public IP addresses. Loading the address externally, such as on a phone over cellular data, is the test that decides.